The moderators of a long-running knitting forum export 620,000 words of old threads, and a volunteer developer wants to send all of it to Claude Sonnet 5.6 in one request to build an FAQ. His rule of thumb says a million tokens holds about 750,000 words, so the export looks safe.

That rule describes models from before the current tokenizer, the component that splits text into tokens. The current one was introduced with Claude Opus 4.7, and with it 1M tokens covers roughly 555k words, or about 2.5M Unicode characters. The context window of Claude Sonnet 5.6 is 1M tokens, so 620,000 words is over the estimate by around 65,000.

He can split the export into two requests or trim the oldest threads. Both figures, 555k words and 2.5M characters, are approximations, so a size check should leave some margin.